**Q: I'm trying to share a skill with our design group in Claude. The group definitely exists, but it isn't offered when I go to share. Why?**

Existing isn't enough for a group to appear. The group needs its **Share resources with this group** visibility setting turned on, and an organization owner has to do that. Contact your owner and tell them which group is missing.

Sharing a skill with a group is available on Claude Enterprise plans only. It also requires the Share with groups toggle, which is off by default and which an owner enables in Organization settings > Plugins & skills in the "Policy" tab. With custom roles, your role needs the Share skills with groups capability too.